**Users of my Zoom App keep losing their sessions and nothing gets logged. I suspect my cookie settings. Is that a reasonable guess?**

It is. Zoom's embedded browser, where a Zoom App's frontend runs, requires cookies set with `SameSite=None` and `Secure=true`. Without those settings, sessions fail silently, which matches what you are seeing. The zoom-apps-sdk skill in the Zoom plugin (anthropics/knowledge-work-plugins) lists this among its key learnings under the heading "Cookie Settings Matter." Both attributes are required, so confirm that your session cookie carries `SameSite=None` as well as `Secure=true`.